**`claudeCode.systemNotifications` and `DISABLE_PROMPT_CACHING` in VS Code**

`claudeCode.systemNotifications` turns on optional system notifications in the new look of Claude Code's VS Code extension. They are for when Claude needs you while you're in another window. Version 2.1.354 (December 21, 2026) added them. `DISABLE_PROMPT_CACHING` turns prompt caching off, as can a per-model variable such as `DISABLE_PROMPT_CACHING_OPUS`, and that release added a dismissible warning in the extension for when one of them does so.